A prototype that sorts maintenance tickets for an elevator service company was written with `AnthropicClient` against the Claude API. Now the company wants production traffic to go through Microsoft Foundry, and the developer has to work out what changes in the C# project.

The Anthropic C# SDK ships Foundry support as its own NuGet package, so the first step is to add it:

```bash
dotnet add package Anthropic.Foundry
```

The class for calling Claude through Microsoft Foundry is `AnthropicFoundryClient`. It needs credentials, and there are two ways to provide them: call `DefaultAnthropicFoundryCredentials.FromEnv()`, or pass explicit credentials.

The helper's name is easy to confuse with the Amazon Bedrock one, `AnthropicBedrockCredentialsHelper.FromEnv()`, which belongs to `AnthropicBedrockClient` in the `Anthropic.Bedrock` package. For Foundry, the pairing is `AnthropicFoundryClient` with `DefaultAnthropicFoundryCredentials`.